A source policy noted only in the CLAUDE.md practice profile would have no effect on installs in the Legal Builder Hub. The installer's gate would find an empty allowlist and drop to permissive regardless of the user's answer, which the `cold-start-interview` skill describes as "silently defeating the headline structural defense." To prevent that, the interview writes the policy to `~/.claude/plugins/config/claude-for-legal/legal-builder-hub/allowlist.yaml`. That is the file `/legal-builder-hub:skill-installer` reads before fetching any skill.